To cap a Claude Managed Agents session at $5, convert the dollars to whole US cents and put the result in quotes: `"500"`. A $1.25 limit becomes `"125"` the same way. The quotes are deliberate, because accepting a string in place of a numeric value means that the API never applies floating-point rounding. This cents string is the `amount` inside `max_list_cost`, part of the `budget` object supplied when a session is created in the Managed Agents beta.

```python
"max_list_cost": {"amount": "500", "currency": "USD"}  # $5
```